**The rebuild rule for leaf verification**

The rebuild rule decides which leaf entries a verifier reconstructs for an event in the Access Transparency transparency log (beta, Claude Compliance API). A leaf entry is a version byte plus the event's canonical JSON. Rebuild it under each leaf version whose fields include every optional field that the served event has as a string, and under no other version. An event with no such field is rebuilt under every version. The event verifies when its inclusion proof matches the leaf hash of any one candidate. An event carrying `user_profile_id` as a string therefore gets only a `0x02` candidate.